**Release checklist for a Java service that streams Claude tool calls**

Work through this list before shipping code that streams Claude Messages API replies with the Anthropic Java SDK and executes tools. A tool call is Claude's request that the application run a function, with JSON input. Part A applies when the service runs tools itself, and Part B when it leaves that to the SDK's tool runner.

**Part A: the service reads tool calls from `MessageAccumulator`**

- [ ] No path calls `accumulator.message()` after leaving the stream early. The method returns a `com.anthropic.models.messages.Message` only when the stream was consumed to its end, and throws otherwise.
- [ ] An input of `{}` is not taken at face value. The accumulated message shows `{}` for tool input that was cut off and also for input that isn't valid JSON.
- [ ] Both `stopReason()` and the input itself are examined before any tool executes.

**Part B: the service uses `toolRunner.streaming()`**

- [ ] The consuming code expects several streams. The runner yields one `StreamResponse` for each turn.
- [ ] No second piece of code executes the same calls, since the runner goes on running the tools in streaming mode.
- [ ] The team knows which bad calls reach the tool. A call that `max_tokens` truncated is skipped by the runner. A call whose input is invalid JSON is executed.
- [ ] Each tool validates its input in its own body before it acts. For a tool that renames a file, for example, this means confirming that the old name and the new name are both present.

The location of the input check is the main difference between the two parts. In Part A it stands between `message()` and the tool call, and in Part B it belongs inside the tool.